A new product manager at a hosting company notices that many sign-ups never put a site online and wonders whether other firms have seen the same pattern. Hostinger did. According to Anthropic's case study on Hostinger, at least half of its customer base consists of business owners and creators who are experts in their own fields but lack coding skills, design expertise, technical knowledge, or some mix of the three. Before the company launched Hostinger Horizons, its AI-powered website and app builder, many of these new users abandoned their projects out of frustration before finishing or launching a website or app. They arrived as aspiring entrepreneurs and creators with ideas they wanted online. The gap lay in technical skill, and Hostinger set out to close it with a builder driven by plain-language descriptions.